**Serving Excel skills to Excel and Word skills to Word**

An organization can give each Office app its own list of admin-provisioned skills, so that each app's list fits more easily inside the 200 skills the Claude add-in keeps from a response. The bootstrap endpoint needs to know which app is calling, and every bootstrap call tells it: the value begins with `claude-excel`, `claude-word`, `claude-outlook`, or `claude-powerpoint`. In Claude for M365 deployed through third-party platforms, that value arrives in the `X-Claude-User-Agent` header.